**What's the prerequisite for getting an edit to my Sign in with Claude OAuth app reviewed, and is anything exempt?**

The app's homepage has to be on a proven domain, one that you've verified in the Claude Console with a DNS TXT record. Without that, a change can't be sent for review. On a live app, edits that start a review include a new name, logo, or homepage.

The exemption is narrow: a change that only removes the homepage or the logo doesn't need the proven domain. Be careful with removing the homepage, however. Adding, removing, or changing the homepage's hostname limits sign-in to test users, and changing it back doesn't lift the limit. Sign in with Claude is a beta feature.